**Q: First day of close in Anthropic's close-management skill: what gets done?**

Close Day 1, or T+1, is the first business day after month-end. The checklist in the close-management skill, from the finance plugin of Anthropic's knowledge-work-plugins repository, gives it eight tasks:

- Confirm that all sub-ledger modules have completed period-end processing.
- Run accounts payable (AP) accruals for goods and services received but not invoiced.
- Post payroll entries, and a payroll accrual if the pay period straddles month-end.
- Record cash receipts and disbursements through month-end.
- Post intercompany transactions and confirm them with counterparties.
- Complete the bank reconciliation with the final bank statement.
- Run fixed asset depreciation.
- Post prepaid expense amortization.